**`envOptions.toBuilder()` and `envOptions.traces().toBuilder()`**

`envOptions.toBuilder()` and `envOptions.traces().toBuilder()` are the two editing points for OpenTelemetry options in the Anthropic Java SDK, where `envOptions` is the result of `OpenTelemetryOptions.fromEnv()`. The first changes top-level options such as the tracer provider. The second changes nested trace options such as the content mode. Starting from `OpenTelemetryOptions.fromEnv()` keeps the options that `fromEnv()` read.

```java
var envOptions = OpenTelemetryOptions.fromEnv();
var options = envOptions.toBuilder()
    .tracerProvider(tracerProvider)
    .traces(envOptions.traces().toBuilder()
        .contentMode(OpenTelemetryContentMode.CONTENT)
        .build())
    .build();
```